Balancing a thorough answer against token efficiency is done on Claude Platform by adjusting how many tokens Claude spends on a response, through the setting called effort. A conversation may need a different level in its later turns than it began with. Supplying a per-message `output_config` makes that change while preserving the prompt cache, and this feature is known as per-message effort.